**Code execution failed, but no fetch error appeared**

*After moving to a web fetch version with dynamic filtering on the Claude API, my logs show a code execution run ending in an error on link-heavy prompts. I do have `max_uses` set. Could those be related?*

They could. Exceeding `max_uses`, the per-turn cap on fetches, surfaces differently depending on where the extra call came from. If Claude invokes web fetch directly once the allowance is spent, you receive a `web_fetch_tool_result` that is an error carrying the code `max_uses_exceeded`. If the surplus calls are made from code execution, which is what dynamic filtering (`web_fetch_20260209` and later) runs on, the code execution run itself ends with an error. Monitoring for the limit should therefore check both places: fetch results and code execution outcomes.